A property management team tests its tenant support agent on a laptop, where the worker gives up on a quiet conversation after a minute. Their deployment installed from a Helm chart holds on for half an hour, and they suspect a bug.

Both numbers are defaults for self-hosted sandboxes in Claude Managed Agents (beta). The idle limit is how long a worker, the process running the agent's tools, waits on an idle session before finishing with it. It is 60 seconds by default, while the `cma-sandboxes` Helm chart starts its workers with 30 minutes.

The setting to change depends on how the worker runs:

* The `ant` CLI worker uses `--max-idle`.
* The SDK helper `EnvironmentWorker` uses `max_idle` in Python, `maxIdleMs` in TypeScript and `MaxIdle` in Go.
* The `cma-sandboxes` chart uses `sandbox.idleTimeout`.